**Q: An app on our Linked platforms page in the Claude Console says "Unlinked," but none of our admins touched it and nobody got an email. How is that possible?**

The app's team may have ended the link from their side. A linked billing (beta) connection can end in three ways: a user with the Admin or Billing role unlinks it on the Linked platforms page, someone unlinks it from inside the app if the app allows that, or the app's team unlinks it. In every case the app then shows as Unlinked on that page.

Emails depend on who acted. Admin and Billing members usually get one when your organization unlinks the app, but may not when the app's team does.